The team behind a recipe-planning app has legacy zero data retention (Legacy ZDR) enabled on the Azure subscription where it calls Claude through Microsoft Foundry. A developer is about to adopt several more platform features and figures that everything sent from this subscription gets the same treatment automatically.

Coverage is decided feature by feature. Legacy ZDR covers the features that Anthropic's feature eligibility table marks as eligible, and it has exclusions as well. Eligibility is also a different question from availability: the list of feature support for Claude in Microsoft Foundry is what shows which eligible features Foundry offers.

For each feature on the roadmap, the developer makes three checks. First, the eligibility table must mark it as eligible. Second, Foundry's feature support list must include it. Third, the planned use must not fall under Anthropic's list of what Legacy ZDR does not cover.